# How to Install the Pull Request Review Crew and Run Its Demo

The pull request review crew is the project in `pr-review-crew/` of anthropics/claude-quickstarts, in which Claude agents review pull requests.

**1. Check the requirements.** It needs Linux, Python 3.11 or later, git and an Anthropic API key. On a Mac, Linux comes from a virtual machine or a container.

**2. Clone and install.**

```bash
git clone https://github.com/anthropics/claude-quickstarts.git
cd claude-quickstarts/pr-review-crew
python3 -m venv .venv && source .venv/bin/activate
pip install -r requirements.txt
python -m playwright install --with-deps chromium   # the demo's page tests need it
echo "ANTHROPIC_API_KEY=your-key" > .env
```

**3. Add `bubblewrap` from your package manager.** Agent commands and the tests that the crew's code runs all execute inside it, cut off from the network and from the key. If your Linux is a container on a Mac, bubblewrap must be able to make user namespaces there, and Docker's default profile blocks them.

**4. Add `ripgrep` only for Claude Managed Agents.** Setting `CREW_RUNTIME=managed` runs the crew on Managed Agents, and the search tools in that mode use `ripgrep`.

**5. Run the demo.**

```bash
python demo.py
```

This builds a copy of `tinyshop/`, a small sample shop, together with a sample pull request. The change contains a bug that none of its own tests catch. The crew reviews it, and the script prints the comment that the crew would post. In the authors' test setup the run took about 14 minutes and cost $0.68, with another $0.40 for Claude Code's own classifier.